**Organization-wide shutoff of Claude Code's suggested prompts**

An administrator who wants suggested next prompts off for every Claude Code user in the organization has two values to set, because a user's own environment variable could otherwise switch the feature back on. Both go in managed settings. One is the environment variable `CLAUDE_CODE_ENABLE_PROMPT_SUGGESTION`, placed under the managed `env` key with the value `false` to block that override. The other is the setting `promptSuggestionEnabled`, also set to `false`.